**Denials that didn't come from a classifier judgment**

Claude Code denies a tool call when the auto mode classifier can't supply a verdict, and from v2.1.301 the `classifier_verdict` attribute of the `claude_code.tool_decision` telemetry event says why. A classifier request that fails through a timeout, connection error or rate limit is logged as `"unavailable"`, which under server-side classifier review also covers a server reply lacking a safety verdict. A check that ran yet produced nothing usable is a separate case and is no sign that the call was judged unsafe. Its value is `"no_verdict"`.